**The Monta plugin for Claude: an overview**

Monta is a plugin in the Claude marketplace, listed at claude.com/marketplace/plugins/monta. Its purpose is operating electric vehicle (EV) charging infrastructure through the Monta API. To do this, the plugin connects Claude to an MCP server that Monta hosts. The plugin's single connector is named Monta API, and it points to the address partner-api-mcp.monta.app.

The marketplace listing describes five kinds of work that a user can do through the plugin. A user can list sites and charge points. A user can also inspect charges, including the breakdown of what each one cost, and pull charger reports and utilisation reports. The fourth kind of work is investigating charging sessions that failed or got stuck. The fifth is administration, which covers managing teams, price groups and webhooks.

Beyond the connector, the plugin ships with two kinds of component. It has four skills, each of which holds knowledge or a workflow for a particular type of request: monta-api, monta-charger-troubleshooting, monta-charging-operations and setup. It also has six commands, each written with a leading slash: /charge-point, /charge-points, /charger-report, /charges, /diagnose and /help.

Access depends on credentials. The plugin requires Monta API credentials, which consist of a Client ID and a Client Secret, and these are created in Monta Hub. Once the plugin is installed, the user runs /monta:setup.